Paired with the code execution tool, the Claude Files API carries inputs in and outputs out. A developer uploads datasets or documents, provides them to the tool by `file_id`, and afterward downloads what the tool generated, such as charts. The two directions follow different rules. Files that the code execution tool creates can be downloaded, while the uploaded inputs have `downloadable` set to `false` and cannot be downloaded.